**Lifetime of the stdio process in MCP**

The stdio process in the Model Context Protocol (MCP) is the process that serves as the open connection when the STDIO transport is used. Specification 2026-07-28 says that MCP clients SHOULD NOT use an individual task, thread or conversation as the lifetime boundary for that process. The recommendation belongs to MCP's statelessness rules, under which an open connection does not represent a conversation or session and a client may interleave unrelated requests on one transport.